**The `version` attribute of `anthropic_beta_agent` as a tracking reference**

The `version` attribute rises with each apply that changes an agent, and referencing it keeps other resources in step. In the Anthropic Terraform provider, a `predefined_agents` entry written this way is updated by any apply that changes the researcher agent:

```hcl
{ agent = { id = anthropic_beta_agent.researcher.id, version = anthropic_beta_agent.researcher.version } }
```

The same pattern on an `anthropic_beta_deployment` moves the deployment to the reporter agent's new version:

```hcl
agent = { agent = { id = anthropic_beta_agent.reporter.id, version = anthropic_beta_agent.reporter.version } }
```